Who stores a workspace's Sealed Safety Data (the encrypted copies of its prompts and responses) matters for the workspace's status. When the workspace uses Anthropic-managed storage, those copies are kept by Anthropic and not in a bucket in the organization's own cloud account. As a result, such a workspace does not count as being on Enterprise Frontier Safeguards (EFS), which is in beta.